# Tokens, caching, and server tools in a session's cost

A Claude Managed Agents session (the product is in beta) makes many model calls, and its `usage` object sorts the tokens from those calls into separate counters.

Input falls into three groups. `input_tokens` counts only uncached input across all model calls. Tokens that came from the prompt cache appear in `cache_read_input_tokens`. Cache-creation tokens appear in the `cache_creation` object, divided by lifetime into `ephemeral_5m_input_tokens` and `ephemeral_1h_input_tokens`. Output needs no such division: `output_tokens` is the total for the session. A session reporting 5,000 `input_tokens` and 20,000 `cache_read_input_tokens` therefore read four times as many tokens from the cache as it took in uncached.

Timing determines how much of the input qualifies for cache reads. Cache entries have a 5-minute TTL (time to live) by default, so turns that follow one another inside that window benefit from cache reads, which reduce per-token cost. The price of a cache read differs by model, so no single figure describes the saving.

Tools executed on the server are counted in `server_tool_use`. Each web search adds to `web_search_requests` and is priced into the session's list cost per request. Web fetch has no per-request charge and is not metered, so `web_fetch_requests` reads `0` and says nothing about whether the agent fetched pages.

Developers and Admins can watch these effects accumulate in the Claude Console session viewer. In its Inspector panel, the Session tab shows cumulative cost over time next to the session's details and metadata, and adds spend against the budget if the session has one. The Threads tab gives status, context size, and cost per thread, with the agent, model, and context usage among the details shown on selection.